**Screening key values from an EFS customer**

Letters, digits and five symbols (`:`, `/`, `.`, `-`, `_`) are the only characters to allow in the key details a customer returns, such as an ARN, a resource name or a vault URI. Apply this check before adding the key through the Admin API for Enterprise Frontier Safeguards (EFS) on Claude Platform. Without it, a customer-supplied string like `@.env` could cause a file's contents to be sent in place of the key value. That file-name handling is a behavior of the `ant` CLI.